**Beta opt-in for downloading eligibility list files**

Because downloading an eligibility list file is a beta capability of the Claude API, a request to `GET /v1/user_profiles/eligibility_lists/{eligibility_list_id}/content` has to declare the matching beta. It does so through the `anthropic-beta` header, which takes an array of beta values. For Download Eligibility List, which is restricted to platforms approved by Anthropic, the value that must appear there is `platform-efs-attestation-2026-11-05`:

```bash
-H 'anthropic-beta: platform-efs-attestation-2026-11-05'
```